**Q: I send PDFs to Claude and want to highlight the table it found on page 3. Can I use the coordinates it returns on my own rendering of that page?**

Not reliably. When you send a PDF through the Claude API, its pages are rasterized (turned into pixel images) on the server, at sizes you don't control. Claude's coordinates are pixel positions in the image it processes, so there is no dependable way to map them onto your rendering.

For highlighting or any other job that needs locations, rasterize the pages to images yourself and send those images. You then know each page's dimensions, and normal image rules apply: a page within the model's size limits matches the coordinates directly, while a larger one is downscaled and needs converting back.